**How do async tools behave on self-hosted Claude Managed Agents? I expected the agent to write a script that makes the calls. We also go through a model gateway, if that matters.**

There's no script on a self-hosted server. An agent with async tools calls them directly, making each call itself.

Your gateway does matter. If the self-hosted Claude Managed Agents server sends model calls through a model gateway, create your sessions without async tools. The same instruction applies when the inference provider is Amazon Bedrock in AWS GovCloud. Since you route through a gateway, check the code that creates sessions and leave async tools out of them.